**Why Claude refused one spreadsheet and read another**

A financial analyst at a company on a Claude Enterprise plan asks Claude to summarize an Excel workbook in SharePoint, and the Microsoft 365 connector refuses. A different workbook opened without trouble an hour earlier.

One explanation is sensitivity label blocking, available on Enterprise plans with some exceptions, in which a Claude Owner or Primary Owner chooses Microsoft Purview sensitivity labels to block. With it on, the connector refuses these items when they carry a chosen label:

* Word, Excel, PowerPoint, PDF, and MP4 files in SharePoint and OneDrive
* Outlook email

It also refuses items it checks whose label it can't determine, so a refusal doesn't prove that the workbook carries a blocked label.

There is a gap in the other direction. If Microsoft reports no label for a file that is in fact labeled, Claude can still read that file.